**Q: Can I leave out the output length limit in an MCP sampling request and let the client choose?**

No. `maxTokens`, the maximum number of tokens to generate, is a required parameter in Model Context Protocol (MCP) Sampling, so a server has to include it when requesting a completion through the client. The client in turn MUST respect the value. That sets it apart from `temperature`, `stopSequences` and `metadata`, which a client MAY modify or ignore. When generation stops because the limit was reached, the stop reason defined for that case is `"maxTokens"`, reported in the result's `stopReason` field.

Sampling is deprecated as of protocol version `2026-07-28`, and new implementations SHOULD NOT adopt it.